**Shell commands that run while a skill loads in Claude Code**

A skill file in Claude Code can contain text of the form `` !`<command>` `` or a ` ```! ` block. These mark injected commands, meaning shell commands executed during the loading of a skill or of a command like `/security-review`. To run a hook ahead of such a command, register it on the `PreSkillShellCommand` event, which needs Claude Code v2.1.332 or a later version.